**Why older Claude Code gave generic login advice for cloud failures**

On Claude Code releases earlier than v2.1.273, a 401 or 403 from Microsoft Foundry, or a 403 from Google Cloud's Agent Platform, produced no provider-specific error. The generic advice shown in its place has no way to refresh an Azure or Google Cloud credential, so the fix lies with the provider's credential or access settings. The wording to recognize on those versions is `Please run /login` or `Failed to authenticate`, which later gave way to errors that name Google Cloud or Microsoft Foundry.